`egressProxyUrl` is a managed configuration key for Claude Desktop on 3P that pins a proxy. Pinning it is one of two fixes for the case where the agent, the Claude Code engine that runs sessions, connects directly while the app goes through a proxy. The other fix is to adjust the PAC (proxy auto-configuration) rule for the inference host, since the answer for the inference endpoint decides which proxy the app hands to the agent.